**Q: How do I look up the versions of memories in a memory store with the Anthropic TypeScript SDK? I was hunting for something under `memories` and found nothing.**

Memory versions have a separate beta sub-resource, `client.beta.memoryStores.memoryVersions`, which sits beside `memories` rather than under it.

`list` takes the store's ID, sends GET /v1/memory_stores/{memory_store_id}/memory_versions and returns a `BetaManagedAgentsMemoryVersionsPageCursor`. For a single version, `retrieve` takes the version's ID, sends GET /v1/memory_stores/{memory_store_id}/memory_versions/{memory_version_id} and returns a `BetaManagedAgentsMemoryVersion`. Watch the first argument, because it differs between the two calls.

```ts
client.beta.memoryStores.memoryVersions.list(memoryStoreID, { ...params });
client.beta.memoryStores.memoryVersions.retrieve(memoryVersionID, { ...params });
```